**Getting an audience-checking MCP server to accept Entra tokens**

Some MCP servers check the `aud` claim to see whom a token was issued for, such as those using Azure App Service Authentication. For such a server to work as a Claude connector with Microsoft Entra ID, it has to permit two values: the API app's Application (client) ID and that app's `api://` URI. A third, the MCP server URL itself, is needed if the registration issues v1.0 tokens, in which `aud` can be that URL. These values don't go in **Allowed client applications**; the correct list is **Allowed token audiences**.